**Code review: "Add summarizer eval"**

The pull request adds an eval produced by `/claude-api build-eval` for a Claude-based summarizer. It was staged like this, with no change to `.gitignore`:

```bash
git add .claude/hillclimb/summarizer/
git commit -m "add eval"
```

**Comment 1: the runner and inputs are missing.** `.claude/hillclimb/summarizer/` holds the eval's artifacts, including transcripts in `traces/`, but the runner and input files can be located in other parts of the codebase, and in this project they are. Nobody can rerun the eval from this commit. Please stage them, and the grader too.

**Comment 2: transcripts came in by accident.** Every `traces/` directory is in the diff. Including them is a valid choice only when the transcripts are evidence we want stored in the repo, and the description makes no such case. Unless there is one, drop them.

**Comment 3: add ignore rules.** Derived files were staged as well. These entries keep generated and bulky output from being added again:

```
**/traces/
report.html
state.json
trajectory/
```

**Comment 4: the message says too little.** A commit that stores an eval should identify the flow and record the baseline score, meaning the result of the full run before any changes. Supposing the baseline was 0.64, "Add summarizer eval, baseline 0.64" would do.

**Comment 5: on withdrawing the PR.** The author suggested keeping the eval local instead. Leaving it uncommitted fits only a one-off that won't be run again, and a prompt rewrite for this summarizer is already planned.